**Which settings show up for a Slack workspace connected to Claude Tag?**

*"I'm new to this. When I read a workspace through the Claude API, what's actually inside `settings`? Is it all plain strings?"*

Not all of it. In the documented example response of the beta Get Slack Workspace endpoint (`GET /v1/organizations/claude_tag/slack_workspaces/{id}`), `settings` has six members: `enabled`, `environment_id`, `guest_policy`, `instructions`, `model` and `reply_mode`. Two of them, `guest_policy` and `reply_mode`, are objects with a `type`, and `enabled` is a boolean.

```json
{
  "enabled": true,
  "environment_id": "environment_id",
  "guest_policy": {
    "type": "allow"
  },
  "instructions": "instructions",
  "model": "model",
  "reply_mode": {
    "type": "automatic"
  }
}
```

Unless you send `include_inherited=true`, a null value means the workspace doesn't set that setting and inherits it.